Novelists paste whole manuscripts into a PHP editing tool, which must decide whether to send a draft to Claude in one piece or split it into chapters. The limit is currently a constant in a config file, and someone has to edit it each time the model setting changes.

The Claude API PHP SDK can supply that number directly. `$client->models->retrieve($id)` fetches a single model, and the result's `maxInputTokens` property is that model's context window, expressed in tokens:

```php
$model = $client->models->retrieve('claude-opus-5-6');
$contextWindow = $model->maxInputTokens;
```

The tool can pass whichever model ID is configured and base its splitting decision on `$contextWindow`. Since the ID is already known, there is no need to go through `$client->models->list()` and page through every model to find it.